After an API key update succeeds in the Claude API, the HTTP 200 response describes the key in JSON. The excerpt below shows some fields of the example response, which also includes `created_by`, `key_type`, `partial_key_hint`, `principal` and `scope`. This response from Update API Key (`POST /v1/organizations/api_keys/{api_key_id}`) is an `APIKey` object.

```json
{
  "id": "apikey_01BcDeFgHjKmNpQrStUvWxYz",
  "created_at": "2024-10-30T23:58:27.427722Z",
  "expires_at": "2024-10-30T23:58:27.427722Z",
  "name": "Developer Key",
  "status": "active",
  "type": "api_key"
}
```